**Managed Agents: can the platform decide per call whether a tool runs? Where is that configured?**

That is the `auto` permission policy in Claude Managed Agents, written `{"type": "auto"}`. It has the server evaluate each tool call. You can set it anywhere a `permission_policy` is accepted:

- in a toolset's `default_config`, or in an individual `configs` entry, on either the built-in agent toolset or an `mcp_toolset` (tools from a connected MCP server)
- on a custom tool, meaning one that your application runs

```json
{
  "type": "agent_toolset_20260401",
  "default_config": { "permission_policy": { "type": "auto" } },
  "configs": [
    { "name": "web_fetch", "enabled": false },
    { "name": "web_search", "enabled": false }
  ]
}
```

Neither kind of toolset defaults to `auto`, so set it explicitly.